A data scientist keeps login tokens for a dozen services on his Windows machine and wonders which of them a sandboxed script could pick up.

In the alpha Windows support of Anthropic Sandbox Runtime (srt), the profile read grant opens parts of the user profile to sandboxed commands for reading. Token files and directories of many tools are protected paths, never granted and explicitly denied to the sandbox group. They include GitHub Copilot's (`%LOCALAPPDATA%\github-copilot`, `.config\github-copilot`), doctl's (`.config\doctl`, `%APPDATA%\doctl`), `.gem\credentials`, `.pgpass`, Composer's `auth.json` (`%APPDATA%\Composer\auth.json`, `.composer\auth.json`), `.databrickscfg`, `.boto`, `.s3cfg`, `.kaggle`, `.oci`, `.railway` and `.supabase`.

Some tools install themselves beside their token file, as Pulumi and Fly do. For those only the file is excluded: `.pulumi\credentials.json` and `.fly\config.yml`.